"A wrong parse poisons every row below it." That warning explains why Claude is instructed to show the user its breakdown of a patent's asserted independent claims and get confirmation before mapping anything. The breakdown splits each claim at commas or semicolons into numbered elements such as `[1a]`, `[1b]` and `[1c]`, and those labels are held stable as the spine of the chart. In Anthropic's claude-for-legal repository this is Step 1, "Parse the claims", of the `/claim-chart` skill's patent workflow.